Marcus is an owner of his logistics company's Claude Enterprise organization. In September 2026, a dispatcher tells him that a friend on a Pro plan writes shared, editable documents with Claude, but nothing like that appears in her work account.

The feature she means is Claude Docs, which lets people write documents together with Claude and their colleagues. It is available on Free, Pro, Max, Ultra, Team, and Enterprise plans, and it's on by default. Enterprise is the exception on timing: there, Claude Docs turns on by default on October 15, 2026. That explains why the friend has it and the dispatcher doesn't yet.

Marcus doesn't have to wait for that date. Owners on Enterprise plans can turn Claude Docs on earlier in Organization settings > Artifacts.